`/regulatory-legal:cold-start-interview`, a skill in Anthropic's claude-for-legal repository, checks for existing material before asking its watchlist questions. It asks whether the user already has a watchlist, a regulatory-tracking spreadsheet or a prior gap-analysis memo. When one is pasted or shared by file path, the skill extracts the regulators and materiality criteria from it. Otherwise it asks one question at a time: which regulators, why each one, and whether there are any the user is not watching but maybe should be.